Anthropic's growth-pulse skill, in the small-business plugin, tells Claude not to invent attribution, the tracing of revenue back to the campaign that produced it. When a campaign's revenue can't be traced, assigning it on a guess yields a return figure that, in the words of the skill's gotchas file, "looks authoritative and is fiction." The file stresses that budgets move on these numbers, so a fabricated return can redirect an owner's money.